**Am I right that editing some config values in Anthropic's commerce reference agents throws away the prompt cache, even if I never touch the prompt file?**

Yes. The commerce-prompt-caching skill in Anthropic's commerce-builder plugin (repository anthropics/commerce-agents) calls these values prompt bytes. They are the fields marked `(prompt)` in `commerce_common/config.py` and in the shopping and merchant role configs, plus `enable_analysis` and `max_items_per_change`, which the merchant tool builder reads. Each of them renders into the static system text or the tool list, the two parts of the request that are meant to stay byte-identical for the life of a deployment. The skill treats changing any one of them as a redeploy, and the next request after the change is a cache miss.